**Before I wire up a webhook handler that runs agent sessions on our hosts, what am I actually integrating with? Is it a separate worker product?**

You're integrating with the Managed Agents API. Prebuilt self-hosted workers are part of Claude Managed Agents, and they are offered on two platforms: the Claude API and Claude Platform on AWS. On both, the Managed Agents API has Beta status and covers all models.

Being in beta brings one requirement: requests must carry the beta header `managed-agents-2026-04-01`. A beta header is the Claude API's way of granting access to features that haven't yet joined the standard API. The requirement is the same for a handler that wakes on `session.status_run_started` and for an always-on worker that polls the queue continuously.